# Prompt reference: sample requests for Claude Code artifacts

An artifact is a live web page that Claude Code builds from a session. Creating one takes a request for an artifact, or just for something visual. Claude Code answers with a link that opens in a browser or the desktop app. The page is shared from its header, and later updates publish to the same URL automatically. These requests are quoted from Anthropic's June 18, 2026 announcement.

**Legal / open source**, a license audit from the repo: "Build an artifact listing every third-party dependency and its license, flagging anything copyleft."

**Privacy**, a map of where personal data is collected, stored and logged: "Trace where we touch personal data across the codebase into an artifact for the privacy review."

**Security**, findings tied to the exact line: "Build an artifact of the auth findings from this review, each linked to the code."

**FinOps / platform finance**, a map from infrastructure-as-code: "Map our cloud resources from the Terraform into an artifact, grouped by service, with the big cost drivers."

**Software engineers**, a walkthrough from the diff and nearby code: "Make an artifact walking through this PR — the diff, the reasoning, and what I tested."

**Designers and frontend engineers**, options built from real components so the one picked is shippable: "Give me an artifact with 5 UX variations of this signup form, built from our component library."

**Staff engineers and architects**, a service map from the real import graph: "Map how the payments service fits together into an artifact, from the code."